Every evening after her clinic shift, Leah opens a practice session and spends her first minutes deciding between flashcards, an essay and a drill. She made a spreadsheet calendar in January, but it stopped matching reality long ago.

The `study-plan` skill in the Law Student plugin of Anthropic's claude-for-legal repository addresses both problems. It describes its output as "a living plan, not a calendar export": it lays out weeks to the exam, sessions per day, subjects per week and session types, and then adapts as the student actually does the sessions. The plan also serves as a shared schedule for the downstream skills, namely bar-prep, flashcards, drill and irac. Because those skills have a schedule to honor, Leah isn't asked "what do you want to study today" each time she opens a session. She starts with `/law-student:study-plan`.